`/claude-api migrate this project to the latest Claude Opus model` is a prompt for Claude Code that asks it to migrate a project's code to a newer Claude model. It opens with `/claude-api` and continues with a plain-language request that names the target. It is suggested for projects that use Claude in Amazon Bedrock on the `bedrock-mantle` endpoint.

```text
/claude-api migrate this project to the latest Claude Opus model
```